**Q: I'm new to running our Claude Desktop 3P deployment. Is there a log that shows when someone saved the desktop configuration or changed a member's role?**

Yes, the Activity Feed, which is part of Anthropic's Compliance API. It keeps an audit record of activity in your organization, including Claude sign-ins, changes to a member's role, and saves of the Claude Desktop configuration and permission policies.

Recording begins when the Primary Owner turns on the **Compliance API** switch under **Organization settings > API**, so turn it on before you need the history. Be aware that the switch starts Compliance API recording in every organization under the same parent organization; check what it captures in your other organizations first.